**Every managed policy I've looked at for Claude Platform on AWS seems to use wildcards. Is there one for a self-hosted sandbox worker that doesn't?**

Yes: `AnthropicSelfHostedEnvironmentAccess` spells out six actions and contains no `Get*` or `List*` wildcard. It grants:

- `GetEnvironment`
- `ProcessEnvironmentWork`
- `GetSession`
- `UpdateSession`
- `GetSkill`
- `CallWithBearerToken`

Of the five AWS managed policies, it is the narrowest that is sufficient to run a self-hosted sandbox worker for Claude Managed Agents. Attach it to the principal that the environment worker authenticates as. The action list is narrow, but the resource is not: like the other four managed policies, it applies to `Resource: "*"`.